**Provisioning once, updating afterward, in the Chat SDK quickstart**

A research analyst in the Chat SDK × Claude Managed Agents quickstart, found at `managed-agents/chat-sdk` in anthropics/claude-quickstarts, is created a single time and revised from then on. Bringing the agent and its sandbox environment into existence is a one-time step, handled by `setup/create-agent.ts`. Later changes to the model or system prompt should land on that same agent, because running `npm run setup` a second time would produce a duplicate. Publishing an edited config as a new version of the existing agent is the job of `setup/update-agent.ts`.